**Placing a named user in a named Zoom breakout room before it starts**

When an app knows a person's name and a room's name, the Zoom Windows Meeting SDK still needs their IDs to preassign them. The Zoom plugin example (anthropics/knowledge-work-plugins) resolves both through the Data interface `IBOData`. It loops over `GetUnassignedUserList()` comparing `GetBOUserName(uid)`, then loops over `GetBOMeetingIDList()` comparing each room's `GetBOName()`. With both IDs found, and while rooms have not yet started, the Creator role calls `IBOCreator::AssignUserToBO`.

```cpp
IList<const zchar_t*>* roomIds = data->GetBOMeetingIDList();
const zchar_t* roomId = nullptr;

for (int i = 0; i < roomIds->GetCount(); i++) {
    const zchar_t* rid = roomIds->GetItem(i);
    IBOMeeting* room = data->GetBOMeetingByID(rid);
    if (room && wcscmp(room->GetBOName(), roomName) == 0) {
        roomId = rid;
        break;
    }
}

bool success = creator->AssignUserToBO(userId, roomId);
```